`AnthropicInferenceAccess` can be read as `AnthropicReadOnlyAccess` with five actions added. On Claude Platform on AWS, the read-only managed policy grants `Get*`, `List*` and `CallWithBearerToken`. The inference policy keeps those three and adds `CreateInference`, `CreateBatchInference`, `CancelBatchInference`, `DeleteBatchInference` and `CountTokens`. It is the narrowest AWS managed policy sufficient to run inference, both synchronous and batch. Narrowest does not mean narrow on reads, however: the retained `Get*` and `List*` wildcards let a principal read all content in every workspace.